Workflows and context are the two customer problems that shape the next stage of AI agent work at Atlassian. That framing comes from Anthropic's case study of the Australian software company, whose products include Jira and Confluence. Customers' workflows already exist, while context, meaning the knowledge a company holds, is presented as the more durable of the two. Atlassian wants to keep solving both, according to the case study.